Starting a Zoom meeting from the full-page Client View of the Zoom Meeting SDK for Web requires the host's ZAK token, supplied as `zak`. If a registration token is required, it goes in `tk`, and the App Privilege Token that addresses the 2026 requirement goes in `obfToken`. The meeting password needs attention to spelling: Client View expects a capital W, as in `passWord`. These four credentials are arguments of `ZoomMtg.join()`.

```javascript
ZoomMtg.join({
  signature: signature,
  meetingNumber: '1234567890',
  userName: 'User Name',
  passWord: 'meeting-password', // Capital W!
});
```